**I clicked "Export data" in Claude and nothing downloaded. Did it fail?**

Probably not. The "Export data" button in Claude's Settings > Privacy starts a request, and the file reaches you later through email. Generating the export can involve a small delay. When processing finishes, a download link goes to the email address associated with your Claude account, so check that inbox. You also need to be signed in to your Claude account when you use the link, or you can't download the data. Download promptly, since the link expires 24 hours after it's created and may work only once.